The owner of a landscaping company has a few spare hours this week and a modest budget for the coming months. He wants search advice sorted by when to do it.

The prioritized action plan from the `/seo-audit` skill, in Anthropic's marketing plugin (anthropics/knowledge-work-plugins), is split along those lines. Quick Wins are marked "do this week": actions that take under 2 hours and have immediate impact, such as fixing title tags, adding meta descriptions, fixing broken links and adding alt text. Strategic Investments are marked "plan for this quarter": actions that require more effort but drive long-term growth, such as building a topic cluster, creating a pillar page, launching a link-building campaign or overhauling site structure.

After running `/seo-audit` on his domain, the owner can spend his free hours on the first list and put the second into his quarterly plan.